**When `anthropic-ai/sdk` alone is not enough**

For two platforms, the Anthropic PHP SDK needs a companion package. A project on the Anthropic managed version of Claude Models on Google Cloud must have `google/auth` available:

```bash
composer require "anthropic-ai/sdk" "guzzlehttp/guzzle:^7" "google/auth"
```

On Claude Platform on AWS, `aws/aws-sdk-php` fills that role. Each package is a soft dependency of a beta client: `google/auth` belongs to `Anthropic\GoogleCloud\Client`, while `aws/aws-sdk-php` belongs to `Anthropic\Aws\Client`.